**Q: Something's broken and I want to try `/debug` from Anthropic's Engineering plugin, but I only have a screenshot and a vague memory of what we shipped yesterday. What should I gather?**

You can begin with what you have. The `/debug` skill in the knowledge-work-plugins repository asks you to describe the problem and says that any of these inputs help:

- an error message or stack trace
- steps to reproduce
- what changed recently
- logs or screenshots
- expected versus actual behavior

Your screenshot falls under logs or screenshots, and yesterday's release counts as what changed recently. The skill's wording is "Any of these help", so the five items are useful inputs, not a required checklist.